The condense_part prompt of the Clinical Trial Forecast skill, published by Anthropic in anthropics/life-sciences, fixes the audience for a condensed report part: a reader with a pharma development or biostatistics modelling background. Claude is told that standard terms of the trade need no explanation and should be used. The prompt lists responder difference in percentage points, non-responder imputation, estimand, co-primary, alpha allocation, attenuation, winner's curse, tetrachoric correlation, mixture prior, conditional power and Monte Carlo interval.